**Hyosup Bae on how LG CNS customers reacted**

Hyosup Bae is Director and Head of Build Center at LG CNS, where the Build Center is the company's 200-engineer technology delivery organization. In Anthropic's case study on LG CNS, he described how customers responded to the company's Claude-powered modernization of legacy systems. "The most memorable customer reaction has been the realization that this is now possible," Bae said.